All-or-nothing validation is how Claude Managed Agents (beta) treats `initial_events`, the events supplied in a session create request. If any one event fails, the entire request is rejected and no session comes into existence; the valid events are not partially applied. Each event's content is judged by the same rules that the send events endpoint uses for events posted to an existing session.